**Async tools and the Claude SDK tool runner**

Async tools are a Messages API feature that lets Claude keep working while a slow tool runs. The tool runner, the beta helper in Anthropic's Python, TypeScript, C#, Go, Java, PHP and Ruby SDKs that automates the agentic loop, does not support this feature. A developer who wants async tools has to skip the runner and write the tool loop by hand, handling tool calls, tool results and the conversation directly.